Hoping to keep its tuned output settings, a team behind a fantasy-football recap newsletter decides to upgrade the model but freeze everything else. They stay on a Claude API version earlier than `2026-10-21` and switch to a model from the Claude 4.7 generation or later. The first recap request returns a 400 error.

Pinning the older version doesn't protect them. Version `2026-10-21` removes `temperature`, `top_p` and `top_k` outright, but earlier API versions already return a 400 error when any of these parameters is set to a non-default value on Claude 4.7 and later models or on Claude Mythos Preview. The newsletter sends a custom `top_p`, so the newer model rejects the request.

The team drops `top_p` from the call, confirms that `temperature` and `top_k` aren't sent either, and moves the tone requirements for the recaps into the prompt.